Sometimes a Claude Managed Agents (beta) session goes idle with `retries_exhausted`, the stop reason for a turn that failed on an error, and no new turn follows. You can continue by sending a `user.message`, or you can read the `result` of every workflow run (each an execution of an agent-written multi-agent program) on your own. Fix the underlying problem before either step. To identify it, look back in the stream at the event that came before the idle: `session.error`.